**Exit code 2 in Claude Code Stop and SubagentStop hooks**

Exit code 2 from a `Stop` or `SubagentStop` hook in Claude Code blocks Claude from stopping. It routes the same way as the `reason` field of a JSON `"decision": "block"` response: Claude receives whatever the hook wrote to stderr as the explanation for why it should continue. In this script, the echoed line becomes that explanation:

```bash
#!/bin/bash
if ! npm test 2>&1; then
  echo "The tests still fail. Fix them before you stop." >&2
  exit 2
fi
exit 0
```